Kenji coordinates a weekend food fair that sells through Ticket Tailor. He has two things on his list: packaging items together for sale beforehand, and keeping track of who has arrived on the day. He wants to know whether one plugin for Claude has tools for both.

The Ticket Tailor plugin, listed in the Claude marketplace, includes a group of tools for each. Its bundle tools are `bundle_create`, `bundle_update` and `bundle_delete`. Its check-in tools are `check_in_create` and `check_ins_get`.

For the packaging job, the three bundle tool names cover making a bundle, changing it and removing it. For arrivals, `check_in_create` is named for creating a check-in and `check_ins_get` for retrieving check-ins. Both groups belong to the plugin's set of tools for interacting with a Ticket Tailor box office account.